**I assumed only the NCR skill feeds the quality dashboard in Claude for Manufacturing. Is that right?**

Not quite. Two skills in the Claude for Manufacturing plugin publish the Quality dashboard: `ncr-writeup` and `root-cause-capa`. A third, `inspection-to-capa`, publishes it indirectly, because it runs those two. The dashboard has the fixed title `<Site>: Quality Register`, for example `Fairview: Quality Register`, and it is one of the two pages per site that the plugin updates in place in the Claude artifact store. It stores `ncrs` records, whose format is defined in `contracts/quality-register-record.md`.